# Runbook: taking repositories away from a Claude Tag Bundle

Use this procedure when a project ends and Claude should lose GitHub access that a Claude Tag Bundle grants in Slack. It relies on the Claude Tag API, a beta for Claude Enterprise organizations only.

**1. Gather credentials.** Besides the Claude Tag API prerequisites, you need the Bundle's `capp_` ID and an Enterprise Admin API key in `ANTHROPIC_API_KEY`. The key needs `read:claude_tag` for reading the lists and `write:claude_tag` for changing them.

**2. Look for access that would remain.** Another Bundle may grant the same repository, and a removal here leaves that access in place. Downgrading has the same gap: a repository in this Bundle's read-only list stays writable in any channel where another Bundle grants write access.

**3. Read the lists just before updating.** An update replaces each list it sends and keeps the other. Whatever a sent list omits is removed, including a repository someone added in claude.ai after your read.

**4. Send the list without the repository.** If the write access list is `["acme-labs/*", "acme/api", "acme/web"]`, this Python call drops `acme/web`:

```python
client = anthropic.Anthropic()

result = client.beta.organization.claude_tag.bundles.repositories.update(
    "capp_011CZkZjLP1cWxj5EtMmdgbq",
    repositories=["acme-labs/*", "acme/api"],
)
```

The read-only list is untouched because the call does not send it. To clear a list entirely, send it empty.

**5. Handle wildcards separately.** When an `owner/*` entry such as `acme-labs/*` covers the repository, replace the entry with the names of the repositories to keep. The API treats those names as additions, so organizations with restricted changes can't take this step. Afterward, the list leaves out repositories that Claude's GitHub App reaches later.